The production Docker Compose deployment is the hardened, single-host way to run an MCP tunnel, and it works with or without programmatic access. It is one of two paths that follow the MCP tunnels quickstart on Claude Platform, where tunnels are in research preview and connect Claude to a private MCP server. The second path is Helm, a Kubernetes deployment that manages credentials automatically. The quickstart also runs on Docker Compose, but it uses manual credential provisioning and is meant for local testing.